The create-viz skill in Anthropic's Data Analyst plugin (knowledge-work-plugins repository) has Claude write Python code with one of two library choices. The default is matplotlib together with seaborn, which the skill describes as best for static, publication-quality charts. The alternative is plotly, described as best for interactive charts or when the user requests interactivity. A user who mentions "interactive" in the request gets a plotly chart with hover, zoom and filter.